These two Python lines in an Agent Skill script give values and no reasons:

```python
TIMEOUT = 47  # Why 47?
RETRIES = 5  # Why 5?
```

An author who cannot say what the right setting is leaves Claude with no basis for working it out. By contrast, `REQUEST_TIMEOUT = 30` can carry a comment that HTTP requests typically complete within 30 seconds, and `MAX_RETRIES = 3` a comment that three retries balance reliability against speed. Unexplained magic numbers such as 47 and 5 are called voodoo constants, a term tied to Ousterhout's law.